**Q: One of our developers left last week and I removed her from the org. I assumed her Claude Desktop tokens would drop out of our numbers, but the total didn't move. Is the page stale?**

The page is working as designed. In the Enterprise Admin Console, the **Desktop usage** page (**Organization settings > Desktop 3P > Desktop usage**) keeps a removed user's session and token counts in your organization's totals. What changes is the identification: her counts now appear with no name and no email address. So removing a member takes away the label on the usage, and the usage itself still adds to what the page reports for your Claude Desktop deployment.